# Case Notes: A Coverage Question with No Known Document Type

A reviewer at a payer organization, working with the Prior Authorization Review Skill from Anthropic's anthropics/healthcare GitHub repository, needs the Medicare policy for a requested service and does not know what kind of document holds it. It might be a National Coverage Determination (NCD), a Local Coverage Determination (LCD) or an Article. The CMS Coverage MCP connector has a tool for this situation.

**Opening move.** `cms_search_all` searches NCDs, LCDs and Articles together, and it is a good starting point when the document type is unknown. The type of document that it turns up suggests the next step.

**If the results point to an NCD.** NCDs are Medicare policies set at the national level, and they apply uniformly across all states. The reviewer can continue with `cms_search_ncds`, which searches that document type.

**If the results point to a regional policy.** LCDs come from Medicare Administrative Contractors, so jurisdiction now matters. `cms_contractors` lists those contractors and their jurisdictions and can be filtered by state or by contract type. The valid state codes for use in the other CMS tools come from `cms_states`.

The skill's resulting recommendation is a draft that the reviewer may accept, reject or override with documented justification.